**I'm just experimenting for now and haven't bought anything from ipgeolocation.io. My understanding is that their MCP server for Claude also works on a free plan. Have I got that right?**

Yes. The IPGeolocation.io MCP Server supports both free and paid API plans, as stated in its plugin listing in the Claude marketplace on claude.com. A paid plan is therefore not the only kind that this official server from ipgeolocation.io works with; a free API plan is supported too, and so is a paid one if you later move to it.